**I set `max_wait_seconds` to 600, so my loop never blocks longer than ten minutes. Correct?**

That number covers only one of two pauses. Anthropic's Python tutorial for an async tool loop on the Claude Messages API keeps two separate limits:

- `MAX_WAIT_SECONDS` (600) caps how long the loop holds a `wait` call, meaning that it leaves the call unanswered while background work runs. The same value is the wait tool's `max_wait_seconds`.
- `MAX_IDLE_SECONDS` (1800) caps how long the loop waits after Claude ends its turn while a call is still running.

The second pause involves no `wait` call and can last 30 minutes.

```python
MAX_WAIT_SECONDS = 600
MAX_IDLE_SECONDS = 1800

{"type": "wait_20261101", "name": "wait", "max_wait_seconds": MAX_WAIT_SECONDS}
```